# Questions Developers Ask About Idle Sessions and Open Workflow Runs

These answers cover dynamic workflows in Claude Managed Agents, which is in beta (header `managed-agents-2026-04-01`) on the Claude API, Claude Platform on AWS, and Claude Models on Google Cloud (Anthropic managed). A workflow is a program that an agent writes to run many agents and combine their results. A workflow run is one execution of it, and its agents work in session threads.

**None of the run's threads is working. Why does the session still say `running`?**
That is the expected status. A run that is running holds the session in `running`, including the stretches when no thread is active.

**What moves the session to `requires_action`?**
Two conditions have to hold together: no thread is working, and a thread is waiting on your client. The session then goes `idle` with that stop reason.

**Can the session be idle while a run is still open?**
Yes. A paused run doesn't hold the session in `running`. The budget is one example: on reaching it, the session goes idle with `budget_reached` while the run remains open. The work stays unfinished until the run ends.

**I received `workflow_run.status_ended`. Can more runs follow?**
They can. On reading one run's result, the agent can start a new run. Check for open runs again before you report the work as finished.

**I defined an outcome for the session. Why hasn't an evaluation started?**
An open run holds evaluation back, and it makes no difference whether that run is running or idle. An evaluation can begin with the turn in which the agent reads the run's result.